Four monitor types, namely validation, metric, comparison and custom SQL, each have their own creation tool in one Claude marketplace plugin for data & AI observability. In that order the tools are `createValidationMonitorMac`, `createMetricMonitorMac`, `createComparisonMonitorMac` and `createCustomSqlMonitorMac`. Two more tools, `getMonitors` and `getAudiences`, come just before them in the tool list. The plugin is Monte Carlo, and the tools belong to its MCP (Model Context Protocol) server.